To define a coding assistant on `claude-opus-5-6` in Claude Managed Agents from C#, gather four things: a name, the model, a system prompt and a list of tools. The model ID is wrapped in a configuration object, and the tool list here contains the agent toolset.

```csharp
var toolset = new BetaManagedAgentsAgentToolset20260401Params
{
    DefaultConfig = new() { PermissionPolicy = new BetaManagedAgentsAutoPolicy() },
};
var agent = await client.Beta.Agents.Create(new()
{
    Name = "Coding Assistant",
    Model = new BetaManagedAgentsModelConfigParams { ID = "claude-opus-5-6" },
    System = "You are a helpful coding assistant.",
    Tools = [toolset],
});
```

The beta call that accepts all four is `client.Beta.Agents.Create`.